A chief technology officer must decide whether to spend more on the AI coding help her programmers have been trying, and she lacks a convincing way to judge its value. MagicSchool, the K-12 AI platform, relied on what its engineers reported. Discussing the team's adoption of Claude Code in a Q&A with Anthropic, Chris Rohlfs, Staff Data Scientist for AI Trust, Safety, and Quality, offered a test: "One important measure of impact is, when you give developers a choice, what do they use?" He presented developer choice as one important measure rather than the only one. The method at MagicSchool was a survey of the engineering team. According to Rohlfs, leadership upgraded the company to an Anthropic enterprise account based on those survey results.